Cache friendliness updates are one of the follow-ups that SEP-1577 (Sampling With Tools, created 2025-09-30) left outside its scope for Model Context Protocol (MCP) sampling, the feature through which servers send `sampling/createMessage` to get model output from clients. The SEP said two pieces were needed. The first was to introduce cache awareness. The second was an `allowed_tools` feature that would enable or disable tools without breaking context caching. Neither piece was adopted as part of SEP-1577.